Plugins in Claude Cowork are bundles that package three kinds of components together: skills (instruction sets Claude loads dynamically for specialized tasks), connectors (links to apps and services that let Claude retrieve data and take actions), and subagents. In an enterprise deployment of Claude Cowork, Anthropic's product for delegating multi-step work to Claude, users get plugins through their organization's private marketplace.